**Q: What's step one for building content moderation with Claude? Write the category list?**

Examples come first, and the categories follow from them. Before developing the solution, write sample content of two kinds: items that should be flagged and items that should not. Make sure the set includes edge cases and challenging scenarios that a moderation system could find hard to handle well. A social media platform might include "It is a great time to invest in gold!" as allowed and "Congratulations! You have won a $1,000 gift card. Click here to claim your prize!" as disallowed. Afterward, review what you've collected and use it to produce a well-defined list of moderation categories.